When a client library presents something as immutable, the caller must be unable to change it, and so the library gives out no reference that would allow a change. A second design rule settles where request-making helpers live: each is attached to the resource it belongs to. A helper here means public code written by hand on top of the generated client. Both rules are stated in the anthropic-sdk-typescript repository's contributor guide, `CLAUDE.md`.